Who determines the amount of thinking, the developer or the model? On earlier Claude models such as Claude Haiku 4.5, the developer handles it manually through `budget_tokens`, and that arrangement is called extended thinking. On models such as Claude Sonnet 5.6 and Claude Opus 5.6, the choice rests with the model and the developer influences it through the effort parameter. That second arrangement goes by the name adaptive thinking.